"Value before credentials" is the philosophy shared by the Claude Managed Agents onboarding flow and the Console quickstart. In the onboarding flow it means that the user goes from an idea to a runnable session before being asked for any authentication. Each credential is flagged at the moment the agent's design makes it relevant. Collection happens once, at session setup, where the credential binds in `sessions.create()` and a smoke test exercises it.